A tech lead has dismissed the same kind of mistaken alert several times and wishes the scanner would remember why; he also wants real problems to arrive with a suggested repair. Two Semgrep features address these wishes, as listed in Anthropic's case study on the cybersecurity company. Memories learns and stores critical, security-relevant context about an environment as users triage findings and fix issues, which eliminates future false positives. Triage here means sorting through findings to decide which need action. Autofix + Remediation guidance suggests one-click code fixes to remediate vulnerabilities, and it gives developers the context they need to understand the changes and feel confident merging them. Semgrep powers these features with a variety of large language models, including Claude.